**Q: We're on Claude Platform on AWS and allowed both of Anthropic's outbound ranges, yet our firewall is dropping OpenTelemetry trace deliveries. Did we mistype something?**

Your rules may be typed correctly and still miss this traffic. On Claude Platform on AWS, OpenTelemetry trace deliveries don't originate from Anthropic's fixed outbound ranges, `160.79.104.0/21` and `153.61.208.0/20`. They come from other addresses, and those can change.

Traces aren't the only exception. On Claude Platform on AWS, and on some other clouds and regions, some calls come from addresses that aren't listed and that can also change. An allowlist made of the two fixed ranges therefore won't match all traffic in those environments.